**A tiny file that was "not checked"**

A zoo's developer assumed that only huge uploads to Claude Enterprise get skipped when classifications are read. Then a 2 MiB feeding schedule came back with `"type": "not_checked"`, and he suspected corruption.

That value belongs to `purview_sensitivity_labels`, the Compliance API field that shows Microsoft Purview sensitivity labels (beta). `not_checked` covers two cases: Anthropic didn't read the labels, as happens with files over 30 MiB, or the read didn't finish. A small file can therefore have it.

Damage is an example under a different value. `unreadable` means Anthropic couldn't read a label, for instance from a damaged, password-protected, or older-format Office file. The keepers' animal photos fall under a third value, `not_applicable`, used for kinds of file that Anthropic doesn't read labels from, such as images. His tool should show the three states separately.